Arjun, a web developer, wants to discuss a failing build out loud, first at his desk and later from his phone.

Voice calls in Claude Code, in beta on Pro, Max, Ultra, and Team plans, start slightly differently on each device. At his desk, Arjun opens a Claude Code session in Claude Desktop or at claude.ai/code, clicks "Talk to Claude" in the prompt box, and begins speaking. Clicking "End call" hangs up. On Claude Mobile he has to open a cloud session, then tap the voice mode icon, which is a sound wave symbol. Tapping the X finishes the call. If that icon is missing from a cloud session on his phone, updating the app is the remedy. Permission prompts and plan approvals still show on screen for him to answer.